Some effects of an admin sign-in with the `ant` CLI for the Claude API stay in one shell, and one spreads to all of them. Unsetting `ANTHROPIC_API_KEY` and exporting `ANTHROPIC_AUTH_TOKEN` are local. They end when the shell closes, or when you unset the token variable and set the key again if you use it. The choice of active profile is shared, so after a sign-in under `--profile admin`, clients in other shells that use the active profile can act as an admin. Reactivating the earlier profile ends that, using `ant profile activate`.

```bash
unset ANTHROPIC_AUTH_TOKEN
ant profile activate default   # if default was active before
```